Priya, a marketing analyst at a pet food brand, notices that her streaming TV results look different this month. She needs to know whether the shift comes from a particular region, a particular video or the kind of screen people watch on.

With Vibe.co, a self-serve streaming TV advertising platform, connected to Claude, she can ask for the numbers in conversation. Claude can report five measures: spend, reach, completion rate, conversions and ROAS (return on ad spend). Each can be broken down by campaign, channel, creative, geography or device. Priya's three suspicions map to geography, creative (the ad itself) and device, so she can request each breakdown in turn. Vibe.co's listing on the Claude marketplace also names the purpose of this reporting: "Spot what changed, so you can act quickly."